**Field guide: marker values in Cowork OpenTelemetry activity records**

The `org_cowork_otlp_settings_updated` activity in the Claude Compliance API feed (`GET /v1/compliance/activities`) sometimes holds a marker in place of a real setting. The markers differ between the endpoint fields and the resource attribute fields, and between the `previous_` and `new_` sides.

| Value | Fields | Meaning |
|---|---|---|
| Empty string | `new_otlp_endpoint`, `previous_otlp_endpoint` | The endpoint was cleared. |
| `<unparseable-url>` | `new_otlp_endpoint`, `previous_otlp_endpoint` | The endpoint was entered in some other form, such as text that is not a URL or a URL whose port is not a number. |
| `<redacted>` | `previous_otlp_endpoint` | An endpoint was set, and its value is not recorded. |
| `<unavailable>` | `previous_otlp_endpoint` | Whether an endpoint was set is not recorded. |
| Empty string | `new_otlp_resource_attributes`, `previous_otlp_resource_attributes` | The attributes were cleared. |
| `<redacted>` | `new_otlp_resource_attributes`, `previous_otlp_resource_attributes` | Attributes were set, and their value is not recorded. |
| `<unavailable>` | `previous_otlp_resource_attributes` | Whether attributes were set is not recorded. |

An endpoint value with no scheme is not a marker. When the endpoint was entered as only a host and port, the activity records it as entered, so `collector.example.com:4318` would appear in exactly that form.

The two markers most easily confused are `<redacted>` and `<unavailable>`. The first confirms that a value existed and withholds it. The second leaves open whether a value existed at all, and it is defined only for the `previous_` fields of the endpoint and the resource attributes.

Seeing `<redacted>` in both resource attribute fields does not show that the attributes stayed the same, since both sides can carry that marker even though the attributes changed.